A logistics company on Claude Enterprise wants Claude in claude.ai to use its internal shipment-tracking MCP server. The infrastructure engineer has shell access to a Linux VM but no admin rights in claude.ai, and she wonders whether she can finish the job alone.

She can't, because setting up an MCP tunnel with Docker Compose is divided between two roles. The engineer deploys the tunnel stack on the Linux host and runs the commands in bash or zsh. The steps inside claude.ai, such as creating the tunnel and its tokens, belong to an Owner, which means someone with the Owner or Primary Owner role. She should line up an Owner before starting.

Docker Compose is the route for a Linux host. If the company wanted to run the stack on Kubernetes, she would set up the tunnel with Helm instead.